Designers at a trade-show booth builder start drafting the moment a job lands, and the job number reaches their claude.ai project two weeks later. The developer expected those first two weeks to shift onto the number once it was added. They stayed under `null`.

The job number is a project tag, a key-and-value label such as `cost_code` and `CC-4410`. In Usage and Cost Analytics API reports, usage is attributed to whatever value the project carried at the time the usage occurred. Setting a tag later moves nothing, and neither does changing or removing one.

The fix is in the order of steps: tag the project before anyone works in it. Tags can be set in claude.ai or through the Admin API, which suits an intake system that issues job numbers. Grouping by project tag is in beta for Claude Enterprise organizations with access to project tags.